The lead of a support team kept watching requests die in Slack. Someone would ask for last week's ticket numbers, a teammate would promise to look, and the thread would go quiet. She wanted a helper that could take a request right there in the conversation and finish it.

Claude Tag fits this need. It is Claude working inside a team's Slack channels, with its own accounts in the team's tools. Anyone who needs something done tags Claude in a channel the same way they would tag a colleague. Claude Tag then picks up the work and follows through in that thread, so the request and the result stay together. Her company needs a Team or Enterprise plan, because individual plans and third-party deployments don't qualify.